# How to set PR Steward rules for a whole repository

PR Steward is an agent that works on GitHub pull requests in repositories where it's on. It pushes commits for review feedback and attempts to fix failing checks and merge conflicts. One file sets how it behaves for everyone in a repository.

**1. Write the file.** Save it at `.claude/skills/steward/SKILL.md`. This version names the work to take on and covers one generated file and one flaky check:

```markdown
---
name: steward
description: House rules for PR Steward in this repository
user-invocable: false
disable-model-invocation: true
---

- Work on failing checks, merge conflicts, and Important findings from Code Review.
- Leave comments from human reviewers to the author.
- Regenerate `package-lock.json` with `npm install`. Don't edit it directly.
- The `e2e-nightly` check is flaky. Re-run it once before you look for a cause.
```

**2. Merge it to the default branch.** Saving the file is half of the job, and the merge completes it.

**3. Test it.** After the file reaches the default branch, open a test pull request. Look for the `claude-pr-steward-watching` label, which PR Steward adds while it watches a pull request. If the label doesn't appear by itself, comment `@claude steward`. Once the label is on, have a teammate leave a review comment. The second rule leaves human reviewers' comments to the author, so PR Steward should push no fix for it.

**4. Review the other instruction files.** PR Steward also reads files such as `CLAUDE.md`, `.claude/CLAUDE.md`, `.claude/rules/`, and `AGENTS.md` at the repository's root. It reads those from the default branch.